# Worked example: tracing one run of the SAST Evaluation Tool

This example follows a single evaluation with the SAST (Static Application Security Testing) Evaluation Tool from Anthropic's GitHub repository anthropics/claude-code-security-review. A developer wants to see what the Claude Code Security Reviewer finds in one pull request (PR) and enters this command, where `example/repo#123` is a placeholder:

```bash
python -m claudecode.evals.run_eval example/repo#123 --verbose
```

**Reading the command.** The text `example/repo#123` fills the PR specification, a positional argument that cannot be omitted and that follows the format `owner/repo#pr_number`. Here the owner is `example`, the repository is `repo` and the PR number is 123. The `--verbose` flag enables verbose logging, so the developer sees detailed progress.

**Where the code goes.** Because the command has no `--work-dir PATH` option, the git repository is cloned and stored in the default location, `~/code/audit`. The tool clones a repository once as a base and creates a lightweight git worktree, a separate working directory tied to that clone, for each PR evaluation. The SAST audit runs in the PR-specific worktree, and the tool takes care of worktree cleanup automatically.

**Where the results go.** The command also leaves out `--output-dir PATH`, so the results directory is the default, `./eval_results`. The tool generates a JSON file there; the example file name in the tool's README is `pr_example_repo_123.json`.

**What the developer reads.** The JSON file contains four kinds of information:

1. Success/failure status
2. Runtime metrics
3. The security findings count
4. Detailed findings with file, line, severity and descriptions